**Splitting an evaluation into three jobs**

Evaluating a prompt for Claude involves three separate jobs: executing one prompt, running and grading one test case, and working through the full dataset of test cases. Claude Academy's "Claude with Amazon Bedrock" course gives every job its own Python function. Prompt execution belongs to `run_prompt`, running plus grading of a single case belongs to `run_test_case`, and dataset-wide orchestration belongs to `run_eval`.

```python
def run_prompt(test_case):
    """Merges the prompt and test case input, then returns the result"""

def run_test_case(test_case):
    """Calls run_prompt, then grades the result"""

def run_eval(dataset):
    """Loads the dataset and calls run_test_case with each case"""
```